**I finally got the research memo the way I want it. How do I keep that setup and get my colleagues producing the same thing?**

Save the workflow as your own skill. After running the legal research memo in Claude Cowork, send a prompt such as:

```
Make what we've done in this task so far into a skill called /research-memo, with my house format, citation style, and jurisdictions built in.
```

A few minutes of conversation is enough, and the skill runs with your standards from then on. Share `/research-memo` with your teammates so that every memo reads the same way and the requester gets a consistent first draft no matter who picks up the request.